**Q: Which computer use versions existed before the toolset, and is code written against them a dead end?**

Two tool versions precede `computer_toolset_20260801`: `computer_20251124` and `computer_20250124`. Neither is a dead end, since an integration built on either one can be migrated to the toolset.

You may also meet two beta header values in older code, `computer-use-2025-11-24` and `computer-use-2025-01-24`. A Messages API request that declares `{"type": "computer_toolset_20260801"}` needs no beta header. Check your model before migrating, though. Claude Opus 4.7, Claude Opus 4.6, Claude Sonnet 4.6 and Claude Opus 4.5 support computer use only through `computer_20251124`, so the move to the toolset also means changing models if you use one of those.